**SEP-2596's warning about latest-only SDK support**

SEP-2596, the Model Context Protocol policy on feature lifecycle and deprecation created on 2026-04-17, obliges Tier 1 SDKs to carry a Deprecated marker for features headed for removal. It also warns of a gap that arises if a Tier 1 SDK supports only the latest specification revision. A consumer who updates such an SDK between releases can move directly from a revision that predates the deprecation to one that postdates the removal. In that case the Deprecated marker is never seen.